**Before drawing anything, Claude apparently writes up a philosophy under the canvas-design skill. What does that write-up look like, and how long is it?**

The canvas-design skill in anthropics/skills gives Claude two moves for generating a visual philosophy, which is the aesthetic movement that the later artwork expresses. First, Claude names the movement in 1-2 words. The skill's example names are "Brutalist Joy", "Chromatic Silence" and "Metabolist Dreams". Second, Claude articulates the philosophy in 4-6 paragraphs that are "concise but complete." The result is saved as a .md file before any .pdf or .png canvas is created.